**On shutdown I was going to loop over every request ID my MCP client has ever used and send a cancel for each. Any problem with that?**

Yes, that breaks a MUST-level rule. In the Model Context Protocol (MCP) specification, version 2026-07-28, a cancellation notification (`notifications/cancelled`) sent by a client MUST only reference a request that meets two conditions: the client itself issued it previously, and it is believed to still be in progress.

Requests you already know are finished fail the second condition, so leave them out of the loop. The wording is "believed" to be in progress, and network latency can still make a cancellation arrive after processing has completed. Both client and server MUST handle that race gracefully.